Developers who want to add live transcription, sentiment analysis, meeting summarization or intelligent automation to Zoom meetings need a way to feed meeting media into AI/ML services as the meeting happens. Real-time media streams are the basis for that work in a guide shipped with the Zoom plugin for Claude. The plugin lives in the partner-built folder of the anthropics/knowledge-work-plugins repository on GitHub, and the guide, filed among the use cases of its general skill, is titled "AI Integration".